To finish a deployment script for a construction company's site-report add-on, a contractor needs credentials, and she plans to paste them into the repository's config file so the next engineer finds them. The script calls the Plugins API of a Claude Enterprise organization, which takes an Enterprise Admin API key. The organization's primary owner creates that key in claude.ai, under **Organization settings** and then **API**, at https://claude.ai/admin-settings/api-access. Uploading needs the `write:plugins` scope.

The config-file plan should be dropped. These keys belong to the organization rather than to a person, and they keep working after whoever created them has left. They should not be shared or checked into source control. An environment variable works instead; this Python SDK client reads the key from `ANTHROPIC_API_KEY`:

```python
client = anthropic.Anthropic()
```